# Questions and Answers: The LLM Judge in Spotify's Honk

Honk is Spotify's internal agent for automating code changes. These answers draw on what Niklas Gustavsson, Spotify's Chief Architect and VP of Engineering, said to Boris Cherny in an Office Hours conversation.

**What was the judge?**
It was a large language model (LLM) used to check that a generated change came out as intended.

**What problem came before it?**
Spotify's first attempts at LLM-driven migrations, in what Gustavsson called the early GPT days, did not work well. Part of the cause was that those models were not good enough. The other part was a naive method of handing the model the code and expecting the full change in one shot.

**Was the judge the only improvement?**
No. Spotify also decomposed the problem in various ways. After many iterations and internal hacks, it consolidated the work into Honk, which originally consisted of homegrown components and was not built on Claude.

**How much did the judge help?**
Gustavsson recalled the success rate on pull requests rising from roughly 20–30% to 80%. He qualified the figures with "if I remember the numbers correctly."

**Does Honk still use it?**
It does not. Spotify removed the judge after finding that the agent and the models, "going back to Claude 3 or 4," had become good enough without it. In his account, both the models and the agent harness caught up.

**What does Honk consist of now?**
It is the Claude Agent SDK in a Kubernetes pod, equipped with tools. Until V2, those tools were a predefined allowlist that Spotify trusted. Users can now add their own, so any internal Spotify tool is available to the agent.